The Claude Console's Usage page and Cost page show what a Claude Console organization uses and what it spends. An administrator finds the Usage page at platform.claude.com/spending/api-usage and the Cost page at platform.claude.com/spending/cost. Both concern the kind of organization that builds with the Claude API.